**The customer approved the app but got no email**

Approval alone doesn't cause Anthropic to email a customer about a new link. If the app's back end fails to exchange the code that follows approval, nothing is sent. Silence is also expected when a customer who is still linked repeats the approval. The event that triggers the message is the back end's code exchange after the customer approves. These rules govern the linking email in Linked billing, a beta part of Claude Platform OAuth where customers pay for an app's Claude API usage.